**I listed my Haiku worker under `subagents`. Why do examples repeat its ID under `workflows`? Seems redundant.**

It isn't redundant, because the two keys are configured separately. In a Claude Managed Agents (beta) `multiagent_20261001` block, `subagents` (delegation to threads) and `workflows` (runs for work with many pieces) each take their own `predefined_agents` list and their own `inline_agents` setting. To send the reading to your `claude-haiku-5-5` worker on both paths, name it in both lists and disable inline agents in both. In Python:

```python
multiagent={"type": "multiagent_20261001",
            "subagents": {"type": "enabled",
                          "predefined_agents": [worker.id, {"type": "self"}],
                          "inline_agents": {"type": "disabled"}},
            "workflows": {"type": "enabled",
                          "predefined_agents": [worker.id],
                          "inline_agents": {"type": "disabled"}}}
```

The lists need not match: here `{"type": "self"}` appears only under `subagents`.